**Q: Zoom Meeting SDK Web, embedded meeting. How do I set the starting video dimensions?**

Pass them to `client.init()`. In Component View, the embeddable mode whose client comes from `ZoomMtgEmbedded.createClient()`, the initial size lives at `customize.video.viewSizes.default`, an object with `width` and `height`. It sits in the same options object as `zoomAppRoot`, which names the element that holds the meeting. The Component View skill in the partner-built Zoom plugin (anthropics/knowledge-work-plugins) gives this example, with a width of 1000 and a height of 600:

```javascript
await client.init({
  zoomAppRoot: element,
  customize: {
    video: {
      viewSizes: {
        default: { width: 1000, height: 600 }
      }
    }
  }
});
```